# Briefing for account Owners: incognito chats on Claude Team and Enterprise plans

Members of a Claude Team or Enterprise organization can use incognito chats, as can users on the Free, Pro, Max, and Ultra plans, since the feature is available to all Claude users. An incognito chat is a temporary conversation that isn't saved to the member's chat history or to Claude's memory. Three points describe how these chats are handled at the organization level.

**Data exports.** On both Team and Enterprise plans, incognito chats are included in the organizational data exports available to account Owners. A conversation that is missing from a member's own chat history can therefore still appear in an export.

**Retention.** Incognito chats on Team and Enterprise plans are kept for 30 days for safety. They can be kept longer in accordance with the organization's data retention policy.

**Compliance API.** Incognito chats are included in the Compliance API. That API is available for Enterprise plans.

When explaining the feature to members, an accurate description separates two views of the same chat. From the member's side, the conversation leaves no entry in chat history and nothing in memory. From the organization's side, the conversation is retained for a period and is included in Owner exports, and on Enterprise plans it is also included in the Compliance API. Describing incognito mode as a way to keep a chat out of the organization's exports would be wrong on either plan.